A logistics coordinator found on Monday that Claude no longer pulled anything from her team's chat tool when she asked about last week's shipment decisions, although it had worked on Friday. She was using enterprise search, the "Ask Your Org" project on Claude Team and Enterprise plans that searches an organization's connected tools through connectors, the links between Claude and services such as Slack.

When connected tools stop working in that project, one cause to rule out is that the connector was recently disabled at the organization level. Owners control which apps are connected, so it is worth finding out whether that setting changed. Two other checks belong alongside it: revisit Settings > Connectors to verify authentication status, and try disconnecting and reconnecting the connector that is giving trouble.